To have each newly filed GitHub issue categorized and given a priority automatically, a repository can run a workflow that listens for the `issues` event with type `opened`. The job needs `issues: write` and `id-token: write`, and it runs `anthropics/claude-code-action@v1`. Automatically labeled and categorized issues are the expected result. Anthropic's Claude Code Action repository documents this setup in `docs/solutions.md` under the name Issue Auto-Triage and Labeling.

```yaml
on:
  issues:
    types: [opened]

jobs:
  triage:
    permissions:
      issues: write
      id-token: write
```